An entity that is included in a shortlist and an entity whose name matches only incidentally are different cases when mentions are being classified. Telling them apart is the purpose of a skill in the AI Visibility - Automations.app plugin from the Claude marketplace. The listing's wording is "Classify entity mentions and distinguish shortlist inclusion from incidental matches," and it describes ai-visibility-entity-mentions.